**I just inherited a big repo and I'm honestly lost in it. If I hook up the Graphify plugin, what kinds of questions about the code can Claude actually help with?**

Quite a range, as long as the repository has been indexed in your Graphify workspace. Claude can find where a symbol, such as a function, is defined. It can show that function's callers (the code that calls it) and its callees (the code it calls). It can trace a path from one part of the code to another, point you to related files and tests, and look into the likely impact of a change you're planning. The impact investigation draws on source locations and evidence from Graphify's graph of code relationships. Those results reflect only what the indexed graph covers.